When is a cheaper prompt, model and effort setup for a Claude app ready to go live? In a search that uses an eval to lower cost without giving up quality, the answer comes from one last run that checks the selected configuration against its gates. Clearing them means release, with no additional round of tuning afterward. That final run is called the joint confirm, and a pass there is the signal both to ship and to end the cost-reduction search.